**Worked example: an MCP tool call from discovery to retry**

A chat application connects over HTTP to an inventory server that follows the Model Context Protocol design in SEP-2575 ("Make MCP Stateless", created 2025-06-18). The proposal is Final and kept as a historical record, and the current MCP specification is authoritative.

**Step 1: discovery.** The application sends a `DiscoverRequest`, whose `method` is `"server/discover"` and whose `params` are optional and empty. Abbreviated, with the server's capabilities omitted from `capabilities`, the `DiscoverResult` looks like this in TypeScript:

```ts
const result: DiscoverResult = {
  supportedVersions: ["2025-06-18"],
  capabilities: {},
  serverInfo: { name: "inventory-server", version: "2.1.0" },
  instructions: "Look up the item before adjusting its stock count.",
};
```

The application picks its version for later requests from `supportedVersions`. The optional `instructions` string explains in natural language how to use the server, so the application adds it to the system prompt to improve the LLM's understanding of the tools.

**Step 2: the call.** The application issues a `CallTool` request and declares its `clientCapabilities` in `_meta`. That declaration governs what the server may include in the response stream, including interactions embedded under SEP-2322's MRTR mechanism.

**Step 3: the stream.** The server chooses, as it MAY for any HTTP request, to reply with `Content-Type: text/event-stream` instead of one JSON object. Several `notifications/progress` messages arrive. Only notifications travel independently on this SSE stream, ahead of the final result.

**Step 4: more input.** The tool needs an elicitation, and the client declared support for it. The server sends no separate request. It returns an `IncompleteResult` with the input request embedded, as it would for sampling or listRoots. The application satisfies the input request and retries the original call.